An API key entered while installing an MCPB bundle, which packages a local stdio MCP server with its runtime, can be kept in the OS keychain and masked in the UI. Writing `secret` will not achieve this, because manifest schema v0.4 has no such field and rejects unknown keys. The correct setting goes on the key's entry in the `user_config` block, where install-time settings are declared, and it reads:

```json
"sensitive": true
```